**Q: New to Claude Managed Agents. I figured an agent can't carry anything over between interactions, so returning users would have to repeat their preferences every time. Is that right?**

It isn't, provided you give the agent a Memory store. With a Memory store, a Claude Managed Agent can learn your users' preferences and remember them across multiple interactions.

The Claude Cookbook recipe to follow is "Build agents that remember your users," written by Gagan Bhat and published in April 2026. It shows how to give your Claude Managed Agents a Memory store for this purpose. You'll find it at platform.claude.com/cookbook under the Claude Managed Agents and Tools categories.